"The configuration as a whole: Must be at most 256 KiB as JSON." is the error that the Enterprise Admin Console shows when a save exceeds its size limit. The 256 KiB covers the entire configuration, including Claude Desktop settings and permission policies along with Claude for Microsoft 365 settings, so the error can appear whichever setting was changed. Long skill URLs and descriptions can hit the limit before the 200-skill maximum. Shortening skill URLs or descriptions, or removing skills, lets the save go through.